**Querying BigQuery data from a Claude Tag channel**

A team that wants Claude to answer questions from its BigQuery datasets inside a channel, with read-only queries and without Claude borrowing anyone's personal credential, needs Claude to have an identity of its own in Google Cloud. That identity is a GCP service account, and its key is the credential Claude connects with. The feature that provides this is the Claude Tag BigQuery connector, and it is usable in every channel where it is turned on.